**`citations` on `text` blocks in Claude API version `2026-10-21`**

The `citations` array on a `text` block is restricted by message role in Claude API version `2026-10-21`. In a `user` message, a `text` block with a non-empty `citations` array makes the Messages API return a 400 error, and this includes `text` blocks inside a `search_result` block. Remove `citations` from those blocks. Two uses remain accepted: citations on `text` blocks in `assistant` messages, such as Claude's earlier replies sent back, and the `"citations": {"enabled": true}` setting on documents and search results.